Gene synthesis vendors run complexity screens that reject DNA sequences on GC content, homopolymers and repeats. For that reason a codon-optimised coding sequence is reported with its GC percentage (the aim is 40–60 %), its longest single-base run (8 or more earns a flag) and any direct or inverted repeats 12 bp or longer. Claude produces this report as part of the developability checks of Binder Gauntlet, the miniprotein binder design skill in the anthropics/life-sciences repository.